**Q: In the claude-quickstarts self-hosted Docker demo, the container exits once a session goes idle. My understanding is that the agent's files still survive for a follow-up message. True?**

True for files in `/workspace`. That directory lives on a per-session Docker volume named `shs-ws-<session_id>`, separate from the short-lived container that served the session. Send the idle session another message with `ant beta:sessions:events send`, and a new container picks it up with the same `/workspace`. Each session has its own volume, and cleanup is manual: the demo's README tells you to remove the volumes of dead sessions with `docker volume rm`.